Stored OAuth credentials from the Claude CLI are usable by the Claude Agent SDK, since the SDK runs that CLI. A developer who has already run `claude login` consequently needs no Anthropic API key to try the SDK's TypeScript AskUserQuestion HTML previews demo, while one without a login session authenticates with an API key. Whichever method is chosen, the demo also needs Node.js 18 or later.